**Q: Pasted my ARN into Claude Tag's AWS role dialog. It says "Enter a role ARN like `arn:aws:iam::123456789012:role/ClaudeTag`". Why?**

That message means the **Role ARN** field in the **Connect an AWS role** dialog rejected the value you entered. The most common cause is that the IAM role sits in the AWS GovCloud (US) or AWS China partition, and Claude Tag can't connect roles from either one. Check which partition your AWS account is in first. If the role is in the standard AWS partition, compare what you pasted with the shape shown in the message:

```text
arn:aws:iam::123456789012:role/ClaudeTag
```

Once the ARN is accepted, Claude Tag uses the role's name as the connection's name.